**Changing the URL is only a third of a tunnel API migration**

A client edited to call `/v1/tunnels` in place of `/v1/organizations/tunnels` has two updates left. Its `anthropic-beta` header must move from `mcp-tunnels-2026-05-19` to `mcp-tunnels-2026-06-22`. Its Workload Identity Federation token must carry `workspace:manage_tunnels` where it used to carry `org:manage_tunnels`. Together these edits take the client off the deprecated Admin API surface for MCP tunnels (Claude Platform, research preview) and onto the Tunnels REST API. The older surface stays functional for a migration window and carries a deprecation notice.